A research lab manager plans to show a roundup of Slack channels at the start of the weekly meeting. Before trying it, he wants to know what the result looks like and whether each channel can be told apart at a glance.

The partner-built Slack plugin in the GitHub repository anthropics/knowledge-work-plugins fixes the layout in its channel-digest command, which summarizes recent activity across several channels. The command tells Claude to present the result in this format:

```
*Channel Digest — <today's date>*

*#channel-1*
- Summary point 1
- Summary point 2

*#channel-2*
- Summary point 1
- Summary point 2

...
```

The top line carries the words "Channel Digest" and today's date. Every channel then gets its own heading, made of `#` and the channel name between asterisks, with that channel's summary points listed as bullets beneath it.